Which inference provider a Code tab session uses in a third-party (3P) Claude Desktop deployment is decided only by the managed configuration. A user cannot switch providers by defining a variable in their own environment or by entering one in the app's Settings. Claude Desktop v2.9939.2 completed this on 2026-09-24 by ignoring all Claude Code provider-selection environment variables, where earlier versions had ignored most of them.